Large language models cannot reliably tell informational context apart from actionable instructions, a finding that Anthropic's "Zero Trust for AI Agents" guide attributes to Microsoft Research. An attacker can hide commands in a web page or an email that an AI agent processes, and the agent carries them out as though they were a legitimate request while the payload stays out of the user's sight. This attack is indirect prompt injection, which the guide considers more insidious than direct injection through user input.